Suppose an expense agent on the Claude Agent SDK (Python) must answer "I need a dollar amount to process this" when a submission has none, and readers of the run function should see that rule in place. The `UserPromptSubmit` hook fits less well here: it lives on the options object, and as of March 9, 2026 its block reason did not reach the caller. Keeping both the wording of the rejection and the logic in your own run code points to a plain-function input check, called before the agent loop.